A confident structure prediction does not prove that a design binds, so someone has to be able to judge the result. For that reason the intended user can read a protein structure and interpret ipTM, pLDDT and interface predicted-aligned-error scores without instruction. Such users are the discovery-group protein engineers, computational biologists and structural biologists, already familiar with binder campaigns, for whom Anthropic's Binder Gauntlet guide was written. Protein design itself is not taught in that guide to the `binder-gauntlet` Claude Code skill.